"Is what I'm looking at still current?" asks Hannah, a support manager who has had a page about an ongoing outage open in her browser for a while. An engineer shared it with her from a Claude Code session that is still running, and she is deciding what to tell her staff.

The page is an artifact, a live web page that captures a Claude Code session's work in progress. Anthropic announced the feature on June 18, 2026, and described how updates reach viewers: when Claude Code updates an artifact, the open page refreshes in place, and teammates see the updates the moment they are published. Hannah can therefore leave the page open, and it will show the most recently published version. The engineer has no new address to send her, since updates publish to the same URL automatically.